**Claude Code content that is paid for on every request**

Two kinds of standing instructions occupy Claude's context in each request of a Claude Code session. One is the content of the CLAUDE.md files that were loaded when the session began. The other is the complete set of instructions governing role, tone, and response format, brought in at the start of the session and once more after any switch; this is the active output style. If that style is Default, no instructions are loaded for it.